**Q: I've just joined a government agency, and my first task is to formally ask Anthropic for some documents. I'm not sure where a request like that should even go. Can you point me the right way?**

Send it by email to Anthropic's designated point of contact for authorities and regulators. Official requests for information or documentation are one of the purposes that this address is reserved for, so a formal document request from a government authority or regulator belongs there. You can find the address in the Claude Help Center, in the article "Point of Contact for Authorities and Regulators." Your agency can use the same address when it simply needs a point of contact at Anthropic or has a governmental submission to remove content.